**`cited_text` is excluded from output token usage**

`cited_text` holds the full text of the blocks that a `search_result_location` citation refers to, copied from a `search_result` block in your Claude Messages API request. Those characters come back in the response, yet they are not counted toward output tokens. A citation that reproduces a long paragraph from your knowledge base adds nothing to the output count through this field.